# User FAQ: daily work in Claude Desktop on 3P

These answers are for people whose organization is moving from Claude Enterprise to Claude Desktop on 3P, meaning the desktop app runs on a third-party provider their admins configured.

**Which features do I keep?**
Chat, Cowork, Code, projects, artifacts, memory, scheduled tasks, file upload, skills, plugins, and connectors are all there. Voice mode, Claude Security, and Claude Tag are not. Claude in Chrome works only if your organization uses the Enterprise Admin Console.

**Can I use my phone or a browser?**
Not after the cutoff date, the last day you can access work in claude.ai. The Claude mobile apps and claude.ai go away then, and you work in Claude Desktop on your work computer.

**Why is the sign-in screen different?**
With per-user sign-in, you authenticate inside the app through AWS IAM Identity Center, Google or Workforce Identity, or Microsoft Entra ID. With the console, you enter your work email, restart, and then sign in to the provider. You'll be asked to sign in again occasionally.

**What is "Trust and resume"?**
It's the confirmation shown when you send the first message in a chat imported from claude.ai. After you click it, your organization's provider generates the reply instead of claude.ai.

**Why didn't my scheduled task run?**
Sessions are local, so long processes and scheduled tasks need the computer on and awake.

**How do I share my work?**
Send the output file. There are no links to chats or projects to pass along.

**Why can't Claude open a site?**
In Chat and Cowork, web fetch reaches only hosts your admin allows. Search may also look different: it's native on Google Cloud and Microsoft Foundry, while Amazon Bedrock needs an added search provider.